**Terminal access and programmer-style work**

Giving Claude access to the user's computer via the terminal was enough for it to write code like programmers do, Anthropic reported on September 29, 2025. A programmer's daily work involves locating the right files in a codebase, writing and editing them, linting, running and debugging, and at times iterating until the code works. The idea that Claude should have those same everyday tools is what Anthropic calls the key design principle behind Claude Code.